To maintain one copy of a Claude Code skill while exposing it from more than one place, keep the real directory anywhere on disk and link to it. You might link both `~/.claude/skills/deploy` and a project's `.claude/skills/deploy` to the same folder. Claude Code takes `SKILL.md` from that shared folder and doesn't load a duplicate. This use of symlinks works for the `<skill-name>` entry in the enterprise, personal and project locations; skills inside plugins follow different symlink handling.